**Apart from tuning a past run, when is the workflow worth a look?**

*Printing a dynamic workflow in Claude Managed Agents costs a turn, so I don't want to do it habitually. Are there moments when it pays off even if I'm not chasing cost or speed?*

Three situations justify it in Claude Managed Agents (beta):

1. You changed the agent's system prompt, and the first run since that change has happened.
2. A phase (one stage of the workflow run) is open, yet no thread gets created.
3. Results differ from one run to the next.

In each case, wait until the work is done and no run is open, then ask the agent to print the workflow it started the run with. Verify the phase names against that run's `workflow_run.created` event.